After extracting the release archive, a developer on an astronomy club's observation-log agent looks for an image name to pull and finds Dockerfiles.

With self-hosted Claude Managed Agents on Kubernetes, you build the three images yourself and push them to a registry that the cluster can pull from. He first sets `REGISTRY` to that registry, `PLATFORM` to the nodes' architecture, and `TAG` to the release's version. Then, from the archive's top directory, he runs:

```bash
docker buildx build --platform "$PLATFORM" -f kubernetes/server/Dockerfile -t "$REGISTRY/cma-server-image:$TAG" --push .
docker buildx build --platform "$PLATFORM" -f kubernetes/dispatcher/Dockerfile -t "$REGISTRY/cma-dispatcher:$TAG" --push .
docker buildx build --platform "$PLATFORM" -t "$REGISTRY/cma-sandbox:$TAG" --push kubernetes/sandbox
```

The server and dispatcher builds each name a Dockerfile with `-f` and end in `.`. The sandbox build has no `-f` and ends in `kubernetes/sandbox`.